# Review checklist for a Claude for Manufacturing artifact

A skill author can check an HTML page against these rules from the Claude for Manufacturing plugin's style guide, `shared/artifact-style.md` in the repository anthropics/claude-plugins-official. Each item names a mistake and the rule it breaks.

- **"Updated" on an unpublished page.** A live dashboard header prints "Updated" only when the page was published in that run. If the same page is offered in the conversation instead, the line must read *Generated [timestamp] · data as of [timestamp]*. The rule follows `live-dashboard.md`.

- **Numbers before sources.** A page built on export-sourced data has to open with the freshness banner, ahead of the numbers, per `absent-is-not-zero.md`. The guide describes it as the one component that is not optional. Confirm that its "Sources" table has these columns:

```html
<thead><tr><th>Source</th><th>Last refreshed</th><th>Covers</th><th>Status</th></tr></thead>
```

- **A finding with only a count.** Every finding needs two or three real example rows. In the guide's words, "A count tells someone a problem exists; an example row tells them what it is."

- **A heavy grid or left-aligned figures.** Tables use hairline dividers between rows. Numbers and identifiers are aligned right in `--font-mono`, and the table is wrapped in `.table-scroll`.

- **A machine shown by colour alone.** On the floor schematic, the SVG redrawing of the plant floor, each machine box prints one of seven state words beside its name and figures: `OK`, `WATCH`, `POOR`, `DOWN`, `NO DATA`, `OEE N/A` or `UNCONFIRMED`. Check that the text is in `--font-mono` and is no smaller than `--text-xs`.